**amendment-history skill**

The amendment-history skill belongs to the Commercial Counsel plugin in Anthropic's claude-for-legal repository. It is invoked with:

```
/commercial-legal:amendment-history [file(s)]
```

The skill works in two ways. It can summarize how a contract has changed across its base agreement and all of its amendments, or it can trace one specific provision to its current controlling language.